A stalled contract review in Claude Managed Agents (beta) may be waiting on money. Dynamic workflow runs, which an agent starts to handle work with many pieces, pause once their session has spent up to its cap. The `workflow_run.status_idle` event reports that a run was paused without giving the reason. If the cap caused the pause, the run resumes after the cap is either lifted to a higher amount or removed. That cap is the session budget, whose amount is given in cents (`"500"` equals $5).